**`--workload-pool` and `GKE_METADATA` for Claude apps gateway on GKE**

The `--workload-pool` flag of `gcloud container clusters update` turns on Workload Identity, the mechanism that lets Claude apps gateway pods on GKE use a Google service account's credentials. Its value is the project ID followed by `.svc.id.goog`. Existing node pools on a Standard cluster need a second change, `--workload-metadata=GKE_METADATA`; Autopilot clusters have that enabled by default. These commands come from the Google Cloud example deployment, which is a working example rather than a supported production setup.

```bash
gcloud container clusters update <cluster> --region="$REGION" \
  --workload-pool="${PROJECT_ID}.svc.id.goog"

# Standard clusters: existing node pools
gcloud container node-pools update <pool> --cluster=<cluster> \
  --region="$REGION" --workload-metadata=GKE_METADATA
```